**I thought Claude Code pulled Skills from my claude.ai account. Mine aren't showing up. What did I miss?**

Claude Code doesn't take custom Agent Skills from claude.ai or from the Claude API. Its Skills are filesystem-based and separate from both, and they need no API upload. Each one is a directory that contains a `SKILL.md` file, placed in one of two locations:

```
~/.claude/skills/    personal Skills
.claude/skills/      project-based Skills
```

To use your claude.ai Skills in Claude Code, put their directories in the personal location if they are for you, or in the project location if they belong to one project. Claude Code plugins give you an additional way to share Skills.